**I have a support-triage agent in Claude Managed Agents. I want to give it one more tool, and I also need a code reviewer. Can the same agent cover both through updates?**

Treat those as two separate decisions. The extra tool is tweaked behavior on what is conceptually the same agent, so update it with `POST /v1/agents/{id}`. A better prompt falls in the same category. Include the existing tools in that update, because the `tools` array is replaced wholesale.

The code reviewer has a different persona and purpose, so create a new agent for it with `POST /v1/agents`. The rule of thumb is to update if you would give the result the same `name`. Triage with an added tool keeps its name, while a code reviewer would get another one.